**Q: I'd rather skip the Claude Code walkthrough. What are the manual steps for sentry-autofix?**

The sentry-autofix quickstart (Claude Managed Agents, in anthropics/claude-quickstarts) can be set up by hand:

```bash
ant auth login
npm install
./agents/setup.sh
$EDITOR .env
npm run fix -- SHOP-1A
npm run dev
```

In `./agents/setup.sh`, `ant apply` creates the agent, environment, and vault, and then `npm run sentry-login` stores the OAuth credential. Set `GITHUB_REPO_URL`, `GITHUB_TOKEN`, and `SENTRY_CLIENT_SECRET` in `.env`. The last two commands are alternatives. `npm run fix -- SHOP-1A` fixes one issue by its Sentry short ID and needs no webhook, while `npm run dev` listens on `http://localhost:3000/webhooks/sentry` for new issues.